Why would a company want a signature before taking someone's work, and would signing stop the author from using that work elsewhere? A freelance developer who writes tools for advisory practices asks this while reading CLA.md in Anthropic's Claude for Financial Advisors repository. The Individual Contributor License Agreement v2.2 gives the reason: to clarify the intellectual property license granted with Contributions, Anthropic must have on file a signed Contributor License Agreement ("CLA") from each Contributor, indicating agreement with the license terms. The document says it is for the Contributor's protection as well as the protection of Anthropic and its users. On reuse, it states: "It does not change your rights to use your own Contributions for any other purpose." The repository's README separately notes that the project is a reference implementation and is not accepting contributions.